**Is federation mandatory for creating sessions?**

*A teammate creates our Managed Agents sessions with cURL and a Workload Identity Federation token. I just have an API key. Must I set up federation before I can create one?*

No. A Workload Identity Federation access token, which you get by exchanging your workload's identity token, is one of the credentials the Claude API accepts. The API takes others too, and an API key is among them, so you can create Claude Managed Agents (beta) sessions with your key.

One caution applies if the sessions run in self-hosted sandboxes that you launch per session. Don't forward your API key or the environment key into the sandbox, because the agent's commands can read the worker's environment variables. The worker there authenticates with the work item's secret, passed as `ANTHROPIC_WORK_SECRET`.